A C# desktop tool writes inspection summaries for home inspectors. Since it was pointed at Claude Sonnet 5, some reports come out blank and others end mid-sentence. The code never sets `Thinking`, and it prints the first content block it receives.

On Claude 5 and later models, and on Claude Mythos Preview, omitting the `thinking` parameter (`Thinking` in the C# and Go SDKs) leaves thinking on. A response can therefore open with `thinking` blocks, which hold Claude's reasoning, before the summary appears.

Two changes fix the tool. First, choose content blocks by their `type` and stop assuming the answer sits at position zero. Second, raise `MaxTokens` so it covers thinking as well as the report, since that cap counts both. The same setting is `max_tokens` in the API, `MaxTokens` in Go, and `maxTokens` in Java and PHP.